Ten tools come with one Claude marketplace connector built around asking experienced people about work decisions. Four of them are named for work groups: `work_group_list`, `work_group_create`, `work_group_update` and `work_group_delete`. The other six fall into pairs, namely `ask` with `ask_read`, `people_search` with `people_profile_read`, and `file_upload` with `file_read`. This tool set belongs to the SuperMe connector for Claude.